A web developer building a webinar sign-up tool has generated a random value and its hash for a Zoom login. Now he needs the link that sends users to Zoom's consent screen, and he wonders what to do with the random value in the meantime.

He is using PKCE (Proof Key for Code Exchange), where the random value is the verifier and its SHA-256 hash is the challenge. In the example from the zoom-oauth skill of the partner-built Zoom plugin (anthropics/knowledge-work-plugins), the object `pkce` holds both, and the URL carries five parameters:

```javascript
const authUrl = `https://zoom.us/oauth/authorize?` +
  `response_type=code&` +
  `client_id=${CLIENT_ID}&` +
  `redirect_uri=${REDIRECT_URI}&` +
  `code_challenge=${pkce.challenge}&` +
  `code_challenge_method=S256`;

// Store pkce.verifier in session for callback
```

The method is stated as `S256` because the default is `plain`. The verifier is stored in the session for the callback, since the token exchange needs it as `code_verifier`.